**Proxy server certificate: the check before applying a route**

The server certificate on an MCP tunnel's proxy in Claude Enterprise has to cover the hostname that a new route to an OAuth authorization server creates. A wildcard certificate already does, and the one from the setup component is of that kind. Any other kind must be renewed with a certificate that also covers the new hostname. Do this check before applying the route to the running tunnel stack.